**After I added a JSON output format to my request, the strict tool arguments stopped streaming piece by piece and now land in one lump. Did I break something?**

Nothing is broken. On the Claude API, a request that uses a JSON output format is one of the cases where a streamed strict tool call (`strict: true`) arrives in full when the call ends. Requests governed by Inference hooks behave the same way.

Treat those two as examples and not as a complete list. In general, strict tool input can be delivered whole at the end or one parameter at a time, and streaming code should accept either. The `tool_use` block begins when its first input is ready, so with whole-call delivery you see the block only once the call is complete.